Jun installed the `anthropic` Python package, read that it can record timing for each Claude request, ran a script and got no traces at all.

The package alone is not enough for OpenTelemetry tracing. It depends only on `opentelemetry-api`, the interface package, which records nothing by itself. Jun has to install `opentelemetry-sdk` and an exporter alongside it. The Claude Cookbook tracing notebook, published October 13, 2026 for Python 3.11+, installs them with this command:

```
pip install -qU "anthropic>=1.14.0" opentelemetry-sdk opentelemetry-exporter-otlp-proto-http python-dotenv
```

Here `opentelemetry-exporter-otlp-proto-http` supplies the exporter that sends spans (timed steps) to a backend over OTLP, the OpenTelemetry Protocol. After installing, Jun registers a global tracer provider with `trace.set_tracer_provider()` before the first call to be traced. SDK tracing was in beta at that date, so span names and attributes can change between versions.